A gateway, proxy, or server that validates requests as an OAuth resource server should receive an access token whose audience (`aud`) is itself. Claude Desktop on 3P sends an ID token by default, and that token's audience is the desktop app's `clientId`. On Microsoft Entra ID, the audience follows from the requested scopes, so the administrator adds the server's API scope to `scopes`. The switch from `id_token` to `access_token` is the `bearerTokenType` attribute of `inferenceIdpOidc` (version 2.7032.0 and later):

```json
{
  "inferenceIdpOidc": {
    "clientId": "<client-id>",
    "issuer": "https://login.microsoftonline.com/{tenant-id}/v2.0",
    "bearerTokenType": "access_token",
    "scopes": "api://<server-app-id>/.default"
  }
}
```